**Q: I've protected my release branch on GitHub, so a Claude Code cloud scheduled task can't possibly push to it, right?**

Only if the rule binds the GitHub access you connected. Branch protection rules and rulesets on GitHub are the right way to control which branches a cloud scheduled task run can push to. GitHub enforces them against the connected access, though, so any rule that this access is allowed to bypass will not stop the push.

Check whether your connected access can bypass the rule on that branch. For context, a run pushes to a `claude/` branch unless the prompt names a different one. Claude Code cloud scheduled tasks (formerly routines) are in research preview, and their behavior may change.